When a subquery returns a large result set, `EXISTS` is preferred to `IN`. Where INNER JOIN is the correct join, LEFT JOIN should not replace it. If a JOIN or a window function can do the job, a correlated subquery should be avoided, and many-to-many relationships call for care because such joins can explode. Claude receives these subquery and join guidelines from `/write-query`, the SQL-writing skill in Anthropic's Data Analyst plugin.